**Q: How is the trailing price-to-earnings multiple worked out in the S&P Global `earnings-preview-single` skill?**

The skill calls it LTM P/E (last-twelve-months price-to-earnings) and computes it for each company as the latest price divided by the sum of the most recent 4 quarterly earnings-per-share (EPS) values. It tells Claude to check in `peer-eps.csv` which 4 quarters are available for each ticker. The skill, part of the S&P Global plugin in Anthropic's financial-services repository, shows this sample row from `calculations.csv`, which records the quarters used:

```
ticker,metric,value,formula,components
D,ltm_pe,24.2x,price/ltm_eps,"price=65.46,ltm_eps=2.70,quarters=Q4_2024+Q1_2025+Q2_2025+Q3_2025"
```

Here a price of 65.46 over LTM EPS of 2.70 gives 24.2x.